Two engineers at a veterinary scheduling vendor copied their per-clinic tagging code from one cloud integration to another and assumed it would behave identically. They want every Claude request tied to the clinic that caused it.

Claude Platform's user profiles attribute requests to an end customer, but the setup varies by cloud platform. The platform decides three things: which organization holds the profiles, what must be linked to that organization first, and where a request carries the profile ID.

On Amazon Bedrock, profiles usually live in a Claude API organization, each AWS account that sends IDs is linked first, and the ID travels in the request body. On Claude Platform on AWS, profiles are created in that platform's own organization, nothing needs linking if they were created there, and the ID goes in the `anthropic-user-profile-id` header. The engineers should answer all three questions separately for each platform.